A workshop instructor wants the agent in riv2025-long-horizon-coding-agent-demo, Anthropic's archived re:Invent 2025 repository, to build a different app from the one it ships with. She asks what defines the app that gets built.

The answer is a project, a named set of prompts stored under `prompts/{project-name}/`. The `PROJECT_NAME` environment variable selects which project the agent uses. Only one file is required in the folder, `BUILD_PLAN.md`, the specification that the agent reads and implements.

`canopy` is the only project that exists in the repository. Besides `BUILD_PLAN.md`, `prompts/canopy/` contains `EXAMPLE_TEST.txt`, `DEBUGGING_GUIDE.md` and `system_prompt.txt`. The instructor would create her own folder with a `BUILD_PLAN.md` and set `PROJECT_NAME` to its name. The `prompts/` directory is baked into the Docker image at build time.